Hannah builds internal tools at a furniture retailer. Her Claude Code plugin needs to reach the company's inventory API, and she has questions about where the configuration goes, how to pass a token and how her commands should refer to the new tools.

The mcp-integration skill in Anthropic's plugin-dev toolkit is for integrating external services, APIs, databases or tools into a plugin through Model Context Protocol (MCP) servers. On placement, it covers server configuration in `.mcp.json` versus `plugin.json`. On credentials, it covers authentication patterns with OAuth, tokens and env vars, plus environment variable expansion for `${CLAUDE_PLUGIN_ROOT}` and user variables. For her commands, it covers MCP tool naming and usage in commands and agents. Integration patterns and performance optimization round out the skill for when Hannah's connection is working and she wants to refine it.